In Section 10.1.9.1, the NIH/FDA clinical trial protocol template from Anthropic's anthropics/healthcare repository asks authors to describe data handling and record-keeping responsibilities for specific parties: the IND/IDE sponsor (if applicable), the award site, clinical sites, laboratories and the DCC (Data Coordinating Center). The description should cover each one's role in data collection, review of data, trial materials and reports, and retention of source documents, files and records. Coding dictionaries to be used and reconciliation processes (if applicable) are described too. Where data are generated in one location and transferred to another group, each party's responsibilities should be stated.